**Q: Our agent currently relies on environment variable credentials kept in a vault. We've been on cloud environments in Claude Managed Agents for a while. Does that keep working if we host the sandbox ourselves?**

That feature stops working. In Claude Managed Agents (beta), environment variable credentials in vaults are tied to cloud environments, where Anthropic runs the sandbox for each session. A self-hosted sandbox, in which a worker program on your infrastructure carries out the agent's bash and file tool calls, doesn't offer them.

Keep this separate from the credentials your application itself uses. Your API key, AWS credentials, or Google Cloud credentials do carry over after a switch. Before migrating, check whether any of your sessions depend on environment variable credentials from a vault, since self-hosted sessions won't have them.